Tokens come before containers, and containers come before the connector. That ordering applies when linking a private Model Context Protocol (MCP) server to claude.ai. The infrastructure team needs tokens to run the tunnel stack in the organization's network, and an Owner or Primary Owner produces them while creating the tunnel in **Organization settings > Tunnels**. With the stack running, the Owner finishes the Claude Enterprise MCP tunnel setup in **Organization settings > Connectors** by adding a connector.